**Q: Two wishes for Claude Cowork: tailor it to my job, and have it repeat a task regularly. Is that one feature or two?**

Those are two separate features. To fit Cowork to your job, install plugins, which add skills and connectors for your role. To have a task repeat, schedule it as a recurring task, which runs it on a cadence. Someone who wants role-specific skills and connectors needs a plugin, while someone who wants the same task to run again at regular intervals needs scheduling. A third feature covers a related need: projects keep folders, instructions, and memory together for recurring work.